**First week with the Claude Messages API. Where in the request does a PDF go, and does it have to be a link?**

It goes in a content block of type `document` inside your message, and a link is only one option. The block's source can be one of three kinds: a URL, base64-encoded data, or a `file_id` from the Files API, Anthropic's upload service. A base64 block looks like this in Python, where `pdf_data` holds the encoded file:

```python
{
    "type": "document",
    "source": {
        "type": "base64",
        "media_type": "application/pdf",
        "data": pdf_data,
    },
}
```

Your platform determines which kinds are available. Among those, decide by where the PDF is, how large it is, and how often you use it.